Playground in the Claude Console generates API usage that is not associated with any API key, and the same was true of the legacy Anthropic Workbench that came before it. In reports from the legacy Usage and Cost API for Claude Console organizations, this usage therefore carries `null` as its `api_key_id`. Grouping the report by API key does not change that, and the value remains `null`.